**Q: What does my Claude Code mod's JavaScript file have to export so that its code gets run?**

Export a function named `register` from the hooks module, which is the mod's code file. When the mod loads, Claude Code calls `register` and passes it a function named `on`. Every call to `on` registers an event handler, called a hook, for the event it names.

```javascript
let calls = 0

export function register(on) {
  on('tool.call', async ($, e, next) => {
    calls += 1
    return next(e)
  })
}
```

This hook runs each time Claude is about to use a tool, adds one to the count, and lets the tool run as usual. Use Claude Code v2.1.287 or later.